**Does the Zoom plugin for Claude include a list of which OAuth scopes unlock which Zoom APIs?**

Yes. The partner-built Zoom plugin in Anthropic's GitHub repository anthropics/knowledge-work-plugins contains a reference file at `skills/oauth/references/classic-scopes.md`, inside the `partner-built/zoom-plugin` directory. An OAuth scope is a named permission that an app requests. The file goes through Zoom's classic scopes by product area, such as Account, Billing, Calendar, Zoom Events and Zoom IQ. Each scope entry gives the scope name, a short description and the APIs associated with it. The file credits Zoom's own documentation as its origin: https://developers.zoom.us/docs/integrations/oauth-scopes/.